**How to Move a Hook from User Settings into a Claude Code Plugin**

A hook is a script that runs in response to a Claude Code event. The plugin-dev toolkit's hook-development skill describes two configuration formats for hooks, and moving a hook between them means changing only the outer layer.

**1. Start with the settings version.** In `.claude/settings.json`, the skill says, events sit directly at the top level, with no wrapper and no description field. This is the skill's file write safety example in that direct format:

```json
{
  "PreToolUse": [
    {
      "matcher": "Write|Edit",
      "hooks": [
        {
          "type": "prompt",
          "prompt": "Validate file write safety. Check: system paths, credentials, path traversal, sensitive content. Return 'approve' or 'deny'."
        }
      ]
    }
  ]
}
```

**2. Leave the event structure alone.** In the skill's examples, an event holds an array of entries. Every entry has a `matcher`, here "Write|Edit" and elsewhere "Write", "Edit" or "*", along with its own `hooks` array of objects whose `type` is `"command"` or `"prompt"`. This inner structure is the same in both formats.

**3. Add the wrapper.** A plugin keeps its hooks in `hooks/hooks.json`, where the events must be placed inside `{"hooks": {...}}`. That outer `hooks` field is required.

**4. Describe the hooks if you wish.** The plugin format accepts an optional `description` field with a brief explanation:

```json
{
  "description": "Brief explanation of hooks (optional)",
  "hooks": {
    "PreToolUse": [...]
  }
}
```